A developer maintains a recipe-planning assistant and is moving it to Claude Fable 5.2. She has heard that the model checks earlier reasoning against the conversation history, and she has set aside a week for rework. Her code keeps one fixed system prompt and one fixed tool list, and it only appends new messages to the end of the transcript.

She can cancel that week. Preserved thinking on the Claude API records, in each `thinking` block's `signature`, the top-level `system` prompt, the set of `tools` and every message before the block, then requires a match when the transcript returns. An application that never changes those parts between requests has nothing to migrate for this check. What she should confirm is that nothing changes indirectly either: the bytes behind a URL, an unpinned MCP tool list, or a proxy altering the request. If none apply, the preserved-thinking work ends there.